The web fetch tool, which lets Claude retrieve full content from specified webpages and PDF documents, is available for all models on three platforms through two APIs each. Those platforms are the Claude API, Claude Platform on AWS, and Claude Models on Google Cloud (Anthropic managed). On each of them, web fetch works in the Messages API, where a `web_fetch` tool is added to the request's `tools`, and in Managed Agents, where it is part of the agent toolset and on by default once that toolset is added.